**We route traffic across several Claude models. Can I use one multiplier to estimate cached-token costs for all of them?**

One multiplier will give wrong numbers, because the price of a prompt cache read varies by model. As a share of the base input price, there are three rates:

- 2.5% on Claude Fable 5.2, Claude Mythos 5.2, Claude Fable 5.1, and Claude Mythos 5.1
- 5% on Claude Opus 5.6, Claude Opus 5.5, Claude Sonnet 5.6, and Claude Sonnet 5.5
- 10% on other Claude models

Applied to base prices, Claude Fable 5.1 at $10 per million input tokens reads from cache at $0.25 per million. Claude Opus 5.6 at $4 works out to $0.20, and Claude Sonnet 5.6 at $2 works out to $0.10. Store the percentage per model in your estimator.